The Qlane plugin for Claude, listed in the Claude marketplace as AI QA that runs an app in a browser on every pull request, comes with three components. They are named bugs, setup-env and test-local-changes. The first reports what Qlane found on a pull request or a recent test run, the second sets up Qlane testing for a repository, and the third tests uncommitted local changes before a pull request is opened.